Marisol owns three bakeries and has started using Claude for her marketing questions. She wants to know whether there is an add-on that deals with how easily nearby customers can find her shops when they search online, including when they ask an AI tool for a recommendation.

The Claude marketplace lists a plugin for this area called Local Falcon. Its listing page is at claude.com/marketplace/plugins/local-falcon, and it describes the product as an "AI visibility and local search intelligence platform". That description covers both halves of Marisol's question: local search, and visibility on AI search platforms. To get started, she opens the Local Falcon listing and uses its "Add to Claude" link, which opens in a new tab.